**Keeping a Claude Code session safe on a shared GPU cluster**

A Claude Code session that submits protein design steps directly with `kubectl` or `sbatch` needs limits on where it acts, what it deletes, how long jobs run, how work is batched, how failures are retried and what gets copied back. Those concerns map to six rules: stay in the box; name, label and remove narrowly; bounded jobs only; one job per tool per batch of candidates; on failure, change something; pull back tables and selected models. The user pastes all six into the session's first message, as Route B of Binder Gauntlet (anthropics/life-sciences) instructs.